**Where to write "not yet" for a lookup function**

Helen is writing a support assistant for a gym's membership desk. One function needs the member's login name, and she wants Claude to hold off on calling it until the member has typed that name. She has considered adding a separate screening step in her own code.

A tool definition in the Claude API includes a `description` field, and that text can carry a precondition as well as a summary. The `get_customer_info` tool in the Claude Cookbook notebook "Tool choice" (published May 15, 2024), which runs on `claude-haiku-5-5`, does this:

```python
"description": "gets information on a customer based on the customer's username. Response includes email, username, and previous purchases. Only call this tool once a user has provided you with their username",
```

The notebook states the rule a second time in its system prompt: "Do not call the get_customer_info tool until a user has provided you with their username. This is important." Helen can word her own condition in both places.